**Glossary: the names under which Claude is offered**

**First-party Claude API.** The REST API at `https://api.anthropic.com`. It gives direct access to the latest models and features, with billing and support from Anthropic. It suits new integrations and projects that want full feature access.

**Cloud platform API.** Access to Claude through AWS, Google Cloud or Microsoft Azure, integrated with the provider's billing and IAM. It suits existing cloud commitments, specific compliance requirements and consolidated cloud billing. Feature availability varies by platform.

**Claude Platform on AWS.** The AWS offering that Anthropic operates.

**Amazon Bedrock.** The partner-operated AWS offering. Its documentation comes in two sets: Claude in Amazon Bedrock (`bedrock-mantle`) and Claude on Amazon Bedrock (`bedrock-runtime`). Bedrock sets its own request size limit, 20 MB.

**Claude Models on Google Cloud (Anthropic managed).** The Google Cloud offering that Anthropic operates.

**Claude Models on Google Cloud (Google managed).** The partner-operated Google Cloud offering, which limits requests to 30 MB. Only the words in parentheses separate this name from the previous one. For both partner-operated platforms, the platform's own documentation has the current size limit.

**Microsoft Foundry.** The route to Claude on Microsoft Azure, operated by Anthropic.

**Claude Managed Agents.** Managed agent infrastructure, whose Agents, Sessions and Environments APIs are in beta. It is available through the first-party Claude API, Amazon Bedrock, Claude Platform on AWS and Claude Models on Google Cloud (Anthropic managed). That list mixes operators: Bedrock is on it although a partner operates it, and the Anthropic-operated Microsoft Foundry is not on it.